Jonas, a graduate student, turns on a citation plugin for his claude.ai account while Claude Code is already open in his terminal. He waits twenty minutes, but the plugin doesn't show up in that session.

In terminal sessions, Claude Code syncs claude.ai plugins once in the background each time it starts. The sync downloads new and updated plugins and removes the ones that he or his organization turned off. A change made mid-session is picked up the next time he starts Claude Code. Terminal syncing requires Claude Code v2.1.273 or later and a sign-in with his claude.ai account.

So Jonas restarts Claude Code. Because the sync can finish after the session has begun, he may see `Plugins changed. Run /reload-plugins to activate.` Running `/reload-plugins` in that session loads the change, or he can leave it for the next start.